**Certificate extensions and the link between CA and server in Claude Enterprise MCP tunnels**

Extensions are named fields inside a certificate that describe what it is for and how it relates to other certificates. When you bring your own certificates to an MCP tunnel in Claude Enterprise, several of them are required.

The certificate authority (CA) certificate needs three. `BasicConstraints` is set to `CA:TRUE` and is marked critical. `KeyUsage` includes `keyCertSign`. `SubjectKeyIdentifier` is present.

The last of these has a counterpart in the server certificate, whose requirements apply only when you issue it yourself. That certificate must carry an `AuthorityKeyIdentifier`, and the value has to match the `SubjectKeyIdentifier` of the CA. The issuer relationship is direct as well: the signature comes straight from a CA that is active on the tunnel. Active means that the CA was added and has been neither revoked nor allowed to expire. The server certificate must also be within its own validity period.

Two further fields concern what the server certificate covers. The Subject Alternative Name lists the names for which it is valid, and two layouts are accepted. One gives a DNS name for the hostname of each route. The other uses the wildcard `*.<your-tunnel-domain>`, which takes in every route. `ExtendedKeyUsage` is conditional: the certificate may omit the extension, but a certificate that has it must list `serverAuth` there.

One rule spans both certificates. The signature on the CA certificate and the signature on a server certificate that you issue must each use SHA-256 or something stronger.